A nightly job might want a few requests to run on US-based infrastructure and the remainder routed to any available geography. With Claude 4.6 and later models, all of them can go into a single submission to the Batch API. What makes this work is support for `inference_geo` inside batches: the US-bound requests specify `"us"`, the others specify `"global"`, and no single inference geo has to cover the whole batch.